When Cowork or Claude Code, running on a member's computer and signed in with that member's account, writes a project document, the organization's AI security server can rule on it, just as for a document the member saves. From the environment where Claude runs code, a file such as a spreadsheet saved to a project is covered too, but project documents that Claude writes there are not. This screening is the Inference hooks file check, a Claude Enterprise beta that doesn't check, or doesn't always check, the new version of projects.